**How does Claude decide which project a bit of usage belongs to, and can that change afterward?**

The moment of use is what counts. In project reports from the Claude usage and cost analytics API (beta, header `analytics-usage-cost-2026-08-24`), usage that's assigned to a project when it occurs remains in that project.

Two kinds of usage can have no project at the time they occur. The first comes from certain sessions, for example a Cowork session started on claude.ai or a chat in Chat and Cowork unified, which brings Cowork's features into claude.ai chat. The second is usage from before a session was added to a project.

Unassigned usage like this stays in the rows with no project, with one exception: usage from before December 15, 2026 (UTC) follows separate rules and can be listed under a project.